A kayak rental owner is preparing answers for a fillable booking form. Names and dates are obvious, but he hesitates at a box that needs ticking and a row of round buttons where one is selected. Should he write "yes", "true" or something else?

The pdf skill in Anthropic's anthropics/skills repository takes these values from the form itself. The script `extract_form_field_info.py` reports a `checked_value` for every checkbox and a `radio_options` list for every radio group. In `field_values.json`, the file of answers to enter, a checkbox is checked by setting `value` to that field's `checked_value`. The example in FORMS.md uses "/On":

```
{
  "field_id": "Checkbox12",
  "description": "Checkbox to be checked if the user is 18 or over",
  "page": 1,
  "value": "/On"
}
```

For a radio button group, `value` is set to one of the `value` entries listed in that group's `radio_options`.